**Who was proposed as an administrator, and for which role?**

When someone is added to, removed from, or given a different role among the proposed administrators of a parent organization's Centralized Management setup, the Claude Compliance API logs a `parent_organization_centralized_management_setup_updated` activity. For the actions `nominee_added`, `nominee_removed` and `nominee_role_changed`, the person is identified in `nominee_account_id`. For `nominee_added` and `nominee_role_changed`, the proposed role (`admin`, `owner` or `unspecified`) is given in `nominee_role`. An excerpt from `GET /v1/compliance/activities`:

```json
{
  "action": "nominee_added",
  "nominee_account_id": "user_01HX...",
  "nominee_role": "owner"
}
```